Will an agent's chosen model work with a status line built from notes between tool calls? It will if the model ID is `claude-fable-5-2` (Claude Fable 5.2), `claude-mythos-5-2`, `claude-fable-5-1`, `claude-mythos-5-1`, `claude-fable-5`, `claude-opus-5-6` (Claude Opus 5.6), `claude-opus-5-5`, `claude-sonnet-5-6` or `claude-sonnet-5-5`. Those nine support progress updates, the beta Claude Platform feature shown on the Messages API by setting `thinking.display` to `"updates"` and sending the `thinking-display-updates-2026-08-18` beta.